**`/plugin-audit` in Living World Kit Lite checks my installed Claude plugins, correct?**

Not correct. The `/plugin-audit` command in oasis-b's Living World Kit Lite for RPG Maker looks at the plugin list of your RPG Maker project, that is, the plugins belonging to the game. It checks that list for two kinds of trouble, order problems and conflicts, and it also summarizes what each plugin does. The word "plugin" applies twice here: Living World Kit Lite is itself a plugin for Claude, listed in the Claude marketplace, while the subject of this audit is the set of plugins inside an RPG Maker MV or MZ project.